**Reactivating plugins, skills, and tasks after an import**

Getting an imported scheduled task going again in Claude Desktop on third-party (3P) depends on its tab. For a task in the Claude tab, open **Scheduled** there and pick any folders or files it used once more. For a Code scheduled task, open **Scheduled** in the **Code** tab. In either case, the task runs on both devices unless it was first disabled on the old one. To get a plugin or skill working, look under **Not active** at **Plugins > Your plugins > Show all**, turn it on, and supply whatever keys or settings the plugin requires.